Adaeze trains new staff at a design studio that uses Claude. She is curious what her colleagues have set as their own preferences, and she asks the studio's developer whether he can pull them together for her instead of her asking each person.

The developer finds a matching call in the Claude Compliance API. It lists organization members' personal preferences:

```
GET /v1/compliance/organizations/{org_uuid}/user_preferences
```

Here `{org_uuid}` is the path parameter that names the studio's organization. The last segment is `user_preferences`, with an underscore, which keeps it apart from the `users` endpoint that lists current members.

One condition applies: this endpoint is in beta. The developer passes that status on to Adaeze along with the plan, so that she knows the report depends on a beta endpoint of the Compliance API.